A freelance developer named Hannah has been hired by a hotel group's operations director to build an internal dashboard. The director wants it to display the staffing data that the company keeps in Zoom, without changing anything. Hannah is filling in the permissions for the app and needs the exact name to request.

The Zoom plugin, a Claude plugin for planning, building and debugging Zoom integrations, includes a reference of classic Zoom OAuth scopes, the named permissions that an app requests. The plugin lives at `partner-built/zoom-plugin` in Anthropic's knowledge-work-plugins repository. Under the category `workforce_management`, the reference lists this scope:

```
workforce_management:read:admin
```

Its description is "View workforce management information", which fits a dashboard that only displays data. Hannah copies the identifier exactly, with the underscore in `workforce_management` and the `:read:admin` ending. It is the only scope that the reference lists in that category.